# Troubleshooting: packages and programs fail when Claude Science runs directly on Windows

These entries apply when Claude Science runs code directly on a Windows PC through the Claude desktop app, outside the default virtual machine. That mode is active after you turn on **Run directly on this PC**, or after you select **Turn on** when the chat offers direct running because the PC can't run the virtual machine. The offer needs desktop app version 19.39161 or later, and direct running leaves files less protected than the virtual machine does.

**A pip install fails.** Look at the app version. From version 19.39161 on, packages come from your organization's package mirror if it has one, and installs fail if that mirror needs a login. Earlier versions use public PyPI.

**A Conda package won't work.** Conda packages don't work yet in this mode. Turn off **Run directly on this PC** to use them. If the PC can't run the virtual machine, connect another machine instead.

**Claude Science's built-in R is unavailable.** The built-in R doesn't work yet when code runs directly, and the remedies are the same as for Conda. Claude can, however, run R scripts with the R that you installed yourself.

**A Git or Node.js script fails.** Git and Node.js scripts may not work in this mode.

**An installed program won't run.** Claude can run programs in your Program Files folder. A program installed in your user folder may not work, and neither may one that needs a license server.